# Worked Example: A Team Chat Standup Bot on Rivet

Suppose a team wants a bot that runs standups inside Zoom Team Chat and knows which channels and members it is dealing with. The rivet-sdk skill of the partner-built Zoom plugin, kept in the anthropics/knowledge-work-plugins repository, covers this case under the name "Team Chat Standup Bot with Channel Intelligence."

**Setup.** Two Rivet client modules work together: `ChatbotClient` and `TeamChatClient`. The chatbot authenticates through Client Credentials. Calls to the Team Chat APIs need either User OAuth or S2S (server-to-server) authentication.

**One interaction, traced.**

1. A team member issues a slash command, which arrives at the chatbot webhook. A webhook is the endpoint at which the bot receives events.
2. The bot turns to the Team Chat endpoints and looks up the channel and member lists.
3. It posts an interactive message card, or updates one that already exists.

**First failure.** Imagine that the command arrives but an endpoint call, such as the member lookup in step 2, fails. The skill warns that endpoint failures result when scopes are misaligned, so the app's scopes are worth comparing with the endpoints that the bot calls.

**Second failure.** Now imagine that no callback reaches the bot at all. The skill's other warning for this scenario concerns the Marketplace event subscription: when the port entered there is wrong, callbacks are prevented.

The two risks sit in different places, one in the scopes behind the bot's API calls and the other in the subscription setting that delivers callbacks to it.